`client.beta.sessions.create`, the TypeScript SDK call that creates a Claude Managed Agents (beta) session, resolves the session's resources (attached files, GitHub repositories and memory stores) as part of the call:

```ts
const session = await client.beta.sessions.create({
  agent: agent.id,
  environment_id: envId,
  resources: [{ type: "file", file_id: file.id }],
});
```

A bad `file_id` or an unreachable repository surfaces here, not mid-run. The call does not by itself provision the sandbox or start work.